**Finding Google's reason for rejecting Claude's token**

When Claude Tag's federated agent access fails against Google Cloud, the reason may be recorded on Google's side, though an empty search proves little: some refused exchanges are never logged, and Claude's token may still have been issued. The relevant records are Data Access audit logs, which stay disabled unless turned on. For the exchange itself, look at the Security Token Service API entry; for service account impersonation, look at the IAM Service Account Credentials API entry. Both appear in Cloud Audit Logs.